A solo lawyer who advises a handful of startups on product launches has no ticketing system and no case software, only a folder of files on his laptop. He wants to know whether the Product Counsel plugin (product-legal) from anthropics/claude-for-legal is still usable for him.

It is. Some of the plugin's features depend on outside systems such as document management, launch trackers, eDiscovery, case management or regulatory feeds. When the user's environment contains an MCP server for one of those systems, the relevant features use it. When no such server exists, the plugin falls back to file upload and manual workflows. For this lawyer, that means uploading the documents himself and handling by hand the steps that a connected system would otherwise cover. If he later adds an MCP server for one of these systems, the features that reference it will use that server.